**Q: Extra diligence columns for government contractor, real estate or regulated financial targets: does claude-for-legal suggest any?**

It suggests additions for all three. The M&A diligence column reference, `references/ma-diligence-columns.md` in the corporate-legal plugin's tabular-review skill, lists topics to add to the default "M&A Diligence — Standard" schema according to deal type:

- Government contractors get novation consent requirements, flow-down clauses, security clearance and FAR/DFARS citations.
- Real estate gets renewal options, rent escalation, CAM (common area maintenance) provisions, subordination and estoppel requirements.
- Regulated financial targets get regulatory approval conditions, capital requirements and FINRA/SEC filing triggers.

The file presents these as common additions to a default set for buy-side review of a target's contracts, which is meant to be extended or cut for each deal.